Maintenance tickets at a property-management firm are triaged by a .NET service that calls Claude. The developer has been surrounding each call with a stopwatch and writing the result to a text file.

The Anthropic C# SDK can replace that workaround with OpenTelemetry spans, which are records of single operations, one for each request that the SDK sends. Install the SDK with:

```bash
dotnet add package Anthropic
```

If the service doesn't use the OpenTelemetry SDK yet, one more command installs it with a console exporter:

```bash
dotnet add package OpenTelemetry.Exporter.Console
```

The console exporter prints spans, which is useful for checking them before an observability platform is connected. The service then registers a tracer provider, the OpenTelemetry object that creates spans and passes them to the exporter. Later, an OTLP exporter pointing to the firm's observability platform takes the console exporter's place.